**Q: Figma design to working web app with Claude Code. Possible?**

Yes. MCP (Model Context Protocol) can enable Claude Code to generate an entire web app using a Figma design. MCP is the open-source standard for connecting AI applications to external systems. In this case, Claude Code is the AI application and Figma is the external system it connects to. The design serves as the basis for the app that Claude Code generates. If you want Claude Code to build a whole web app from a Figma design, MCP is the piece that makes that link possible.